**Pre-launch checklist for a Claude API memory tool backend**

Run through these items before shipping an application that uses the memory tool, the feature that lets Claude create, read, update and delete files which persist between sessions and carry information from one conversation to the next.

1. **Storage has an owner.** The memory tool runs client-side, which means that your implementation controls storage. Confirm that someone on the team is responsible for that code.
2. **SDK helpers were considered.** Four SDKs provide helper classes or functions for implementing the memory backend: Python, TypeScript, Java and C#. A project in one of those languages can start from them.
3. **Users are separated.** Access control is not built into the reference implementations. If more than one person uses the system, your tool handlers must keep a memory directory per user.
4. **Requests are authenticated.** Authentication for a multi-user system belongs in the tool handlers too, alongside the per-user directories.
5. **No secrets reach memory files.** Passwords, tokens, API keys and other secrets are never to be stored there. Look at what the application exposes to Claude and make sure that none of it ends up saved.
6. **Personal data was reviewed.** Personally identifiable information (PII) calls for caution. Check data privacy regulations such as GDPR and CCPA before the backend persists user data, not after files have accumulated.

Items 3 and 4 apply to multi-user systems. Items 5 and 6 do not depend on the number of users.